A warehouse supervisor is halfway through reorganizing a delivery plan with Claude when his shift ends. The night supervisor has to finish it, and he worries that the reasons behind his choices will be missing when she takes over.

Jetpost, a plugin in the Claude marketplace, supports this kind of handoff. It lets a user start a task in Claude and hand it off to a teammate or to another AI tool. The listing says that nothing gets lost, and it gives the reason: "Every note carries the full context." In practice the supervisor passes the unfinished plan along as a Jetpost note, sent to his colleague without leaving the chat, and it lands in her Jetpost inbox. Had he wanted another AI tool to continue the work, the same handoff feature would apply.